"Why is it quicker in my terminal than in production?" wonders an engineer at an auction site. She uses Claude Code on the Max plan, while the site's lot-description writer calls Claude Opus 4.8 through Amazon Bedrock.

Fast mode is a likely explanation. It is a research preview offering significantly faster output token generation at premium pricing, and it reached Claude Opus 4.8 on May 28, 2026. That same day, Max plan users in Claude Code began defaulting to fast mode on Claude Opus 4.8, which covers her terminal sessions. The research preview for this model was available on the Claude API only, so the Bedrock deployment didn't have it, even though the model itself was offered there. Under those launch terms, getting fast mode for the lot descriptions meant sending those requests through the Claude API.